**Worked example: choosing follow-ups after a rebalance review**

Suppose an advisor runs the portfolio-rebalance-review skill, from Anthropic's Claude for Financial Advisors plugin, on the Harrington household. The analytics step (Step 2b) ran on a saved portfolio and Step 4 drafted a rebalance plan, so Claude can choose its closing offers from the skill's full set. That set has three further reads on the Step 2b portfolio: thematic and factor exposure, concentration and flagged issues, and a wealth projection. It also has an alternative approach, meaning contributions only or a rebalance to the band edge rather than to target, and a current-against-proposed comparison in Advisor Center. Had the advisor been getting ready for a client meeting, /pre-meeting would be offered too.

The comparison offer has to disclose its side effect. The skill's wording is: "compare today's book against the proposed one in [platform], which saves the proposed book to your library there as "[name]" (I can't delete it afterwards)".

The advisor accepts the wealth projection and the comparison, and Claude runs those two and nothing else. The projection comes from the platform's projection read as percentile bands simulated from forward assumptions. Claude labels it a hypothetical range, never a forecast or a plan result, and folds it into the file's Further reads section, framed as the platform's own finding.

Accepting the comparison runs Step 4b and counts as the advisor's agreement to saving the proposed book, so Claude doesn't ask again. The results go where Step 4b directs, which is the drift analysis's Before / After section. If the advisor had taken the alternative approach, Claude would have placed it beside the plan it is an alternative to.